A `browser_state` block describes browser tabs inside a `tool_result` for Claude's browser use tool. Its `tabs` array has entries with four fields: `tab_id`, `title`, `url`, and `active`. When your application answers a `navigate` call, this block reports the tab that was loaded.

```json
{
  "type": "browser_state",
  "tabs": [
    {
      "tab_id": "tab-1",
      "title": "Documentation",
      "url": "https://example.com/docs",
      "active": true
    }
  ]
}
```